On a museum's audio-guide tablet, visitors ask Claude about paintings and then stare at a blank panel until the whole answer arrives. The developer wants the text shown as it is generated, plus the complete message afterward for the visit history.

The app already uses the SDK helper for message threads, a Claude API beta (header `message-threads-2026-08-12`) that keeps the conversation on the server so each turn sends only new messages. The helper has one method that streams a turn and one way to read the finished response:

| SDK | Stream the turn | Finished response |
| --- | --- | --- |
| Python | `thread.stream(...)` | `stream.get_final_message()` |
| TypeScript | `thread.stream(...)` | `stream.finalMessage()` |
| Ruby | `thread.stream(...)` | `stream.accumulated_message` |
| C# | `thread.SendStreaming(...)` | `thread.LastMessage` |
| Go | `thread.SendStreaming(ctx, params)` | `thread.LastMessage()` |
| Java | `thread.sendStreaming(...)` | `thread.lastMessage()` |
| PHP | `$thread->sendStream(...)` | `$thread->lastMessage()` |

The C#, Go, Java, and PHP accessors don't return a refused turn. A refusal has to be read from the stream's events.